`read:compliance_activities` and `read:org_audit` are the two scopes that let a Compliance Access Key read Security posture activities from the Compliance API Activity Feed. Either one is enough, and the key must also cover the organization whose activities you want in your SIEM (security information and event management) system. A cURL request to `https://api.anthropic.com/v1/compliance/activities` sends the key and the version in two headers:

```bash
-H "x-api-key: $ANTHROPIC_COMPLIANCE_ACCESS_KEY" \
-H "anthropic-version: 2026-10-21"
```